Leila took over as Claude Console administrator from a colleague who left, and the handover note says only that the company was approved for something from Anthropic. She needs to learn what it is and whether she has to attach it to workspaces herself.

Both answers are in one place. What Anthropic issues to an approved organization is called a program, and an organization Admin finds it by signing in to the Claude Console and going to Organization settings > Programs. Each program card there shows whether the program applies automatically or needs workspaces assigned. The Cyber Verification Program is an automatic one, applying to every workspace that meets its requirements. Leila must hold the organization Admin role to see this, because other roles cannot view or manage these grants.